The RTMS webhook handler in the Zoom plugin's AI Integration guide (Anthropic's knowledge-work-plugins repository) starts an AI pipeline on a meeting's real-time media. It checks for the event `meeting.rtms_started`, reads `server_urls`, `stream_id` and `signature` from `req.body.payload`, and connects the pipeline to the first server URL with the stream ID and signature. It then responds with HTTP 200.

```javascript
app.post('/webhook', (req, res) => {
  if (req.body.event === 'meeting.rtms_started') {
    const { server_urls, stream_id, signature } = req.body.payload;
    
    // Start AI processing pipeline
    aiPipeline.connect({
      url: server_urls[0],
      streamId: stream_id,
      signature: signature
    });
  }
  res.status(200).send();
});
```